An instructional coach reading a colleague's tiered plan spots a note at the bottom and asks what it means for trusting the standards language. The plan came from Anthropic's k12-lesson-differentiation skill (repository anthropics/k12-teacher-skills), run without the Learning Commons Knowledge Graph, or KG, the connector that supplies academic standards.

The skill works with or without that connector. When it is not connected, Step 2 tells Claude to proceed from best knowledge and to add this footer to the teacher plan: "Generated without the Learning Commons KG. Standard text, prerequisite grounding, and misconceptions reflect general best practice." Claude is also told not to invent KG citations. The footer tells the coach that those three elements reflect general best practice and were not drawn from the Knowledge Graph.